Availability of the MCP connector spans four platforms, and it is in beta on every one: the Claude API, Claude Platform on AWS, Claude Models on Google Cloud (Anthropic managed) and Microsoft Foundry. The connector is the feature that lets Claude's Messages API reach remote Model Context Protocol (MCP) servers directly, so that no separate MCP client has to be implemented.